**A null `block_ms`**

`block_ms` (TypeScript: `blockMs`; Go: `BlockMs`) normally holds the milliseconds that each poll waits for work, but it also accepts a null value. The option belongs to the work poller, the SDK helper that claims sessions from the queue for Claude Managed Agents self-hosted sandboxes (beta). With null, the poller makes a non-blocking check instead of its default 999ms long-poll. The null value is spelled differently in each SDK:

- Python: `None`
- TypeScript: `null`
- Go: `param.Null[int64]()`